Kwame leads the team that owns the login code at an online retailer. Other teams sometimes change it in pull requests he never sees, and he wants a summary whenever that happens.

A webhook routine in Claude Code handles this. Webhook routines, part of the routines research preview that Anthropic launched on April 14, 2026, start with GitHub: a routine is subscribed to GitHub repository events, and Claude creates a new session and runs the routine for every PR matching the user's filters. Anthropic's example prompt matches Kwame's need:

```
Please flag PRs that touch the /auth-provider module. Any changes to this module need to be summarized and posted to #auth-changes.
```

GitHub was the starting point. Anthropic said at launch that it planned to expand webhook-based routines to trigger from more event sources in the future.